# How to manage a customer's record with the User Profiles API

A platform built on the Claude API often makes requests on behalf of many customers of its own. The User Profiles API lets the platform register those end customers so that every request can state who it is for. The record for one customer is a user profile, and five endpoints cover its life.

**1. Register the customer.** Call Create User Profile. The call registers one end customer and gives you the ID to send on the requests you make for them.

```
POST /v1/user_profiles
```

**2. See who is registered.** List User Profiles returns the profiles in your organization. Unless you ask otherwise, the newest come first.

```
GET /v1/user_profiles
```

**3. Check one record.** Get User Profile fetches a single profile by its ID, so you can check the details stored for it.

```
GET /v1/user_profiles/{user_profile_id}
```

**4. Change details.** Update User Profile uses `POST` on the profile's own path. Send the fields that should change, and any field you leave out keeps its current value.

```
POST /v1/user_profiles/{user_profile_id}
```

**5. Remove the profile.** Delete User Profile removes the record. An end customer closing their account is one occasion for calling it.

```
DELETE /v1/user_profiles/{user_profile_id}
```

Two of these calls share the `POST` method and differ only by path. A `POST` to the collection path creates a profile, while a `POST` to a path ending in `{user_profile_id}` updates one that already exists.